Node.js 20 is the oldest Node.js version accepted by Anthropic's customer support chat quickstart, so a developer needs that version or a newer one before running `npm install`. The SDK the app is built on is `@anthropic-ai/sdk` v1.x, which is the Anthropic TypeScript SDK. Both details apply to the Claude Customer Support Agent, found in the `customer-support-agent` directory of anthropics/claude-quickstarts on GitHub.